**Reusing a skill's guidance in pull request reviews**

A team that already wrote its API conventions as a skill in the repository can have pull request reviews follow them. With Code Review in Claude Code, the way to do it is to include the skill's file from the root `REVIEW.md`, alone on its line:

```markdown
@.claude/skills/api-review/SKILL.md
```

Here `api-review` is the skill's folder, which must sit immediately beneath `skills/`, and the path starts at the repository root. Protect the branch that `REVIEW.md` is read from, because without protection the skill isn't included.